**`Id` or `ID`: copying Claude Tag field names between SDKs**

One letter separates the Java and PHP names for Slack identifiers in the beta Claude Tag API, which serves Claude Enterprise organizations only. Java ends them in `Id` (`slackChannelId`, `slackWorkspaceId`), whereas PHP ends them in `ID` (`slackChannelID`, `slackWorkspaceID`). Go and C# keep the `ID` ending and capitalize the first letter as well, giving `SlackChannelID` and `SlackWorkspaceID`. Every variant maps to the API's `slack_channel_id` or `slack_workspace_id`.